**How does Claude know a package exists before opening it?**

A garden center's developer plans to install separate guidance packages for roses, lawns, pests, ponds and twenty other topics. She worries about two things: that Claude won't know they are there, and that all of them will fill the context window.

Level 1 of Agent Skills answers both. Level 1 is a Skill's metadata, the `name` and `description` in its YAML frontmatter:

```yaml
---
name: pond-care
description: Plan pond planting, filtration and seasonal upkeep. Use when the user mentions ponds, water plants or fish.
---
```

Claude always loads this metadata at startup and includes it in the system prompt, at about 100 tokens per Skill. Until a Skill is triggered, only its name and description occupy context. She can therefore install many Skills without a context penalty.